Lena, a board game designer, wrote careful instructions for her agent on generating dice rolls, with a one-word summary at the top: "Randomness." She is worried that asking "Roll a d20" will not make the agent pick those instructions up.

Her file is the `SKILL.md` of an Agent Skill, and the summary is its `description` field, which sits in the frontmatter between the `---` lines. The `description` tells the agent when to use the skill, and it is how the agent decides whether to activate it. The agent loads the full instructions after it has matched a request to that description.

Lena should therefore state what the skill does and which requests call for it, as the `roll-dice` example skill does:

```markdown
description: Roll dice using a random number generator. Use when asked to roll a die (d6, d20, etc.), roll dice, or generate a random dice roll.
```